How does a call in the Anthropic PHP SDK indicate which optional argument a value belongs to? It writes the parameter's name, a colon and then the value, and this form is mandatory wherever the parameter has a default. The short Claude API request below is written that way throughout:

```php
$client = new Client();

$message = $client->messages->create(
    maxTokens: 1024,
    messages: [['role' => 'user', 'content' => 'Name three rivers']],
    model: Model::CLAUDE_OPUS_5_6,
);
```

The PHP feature in use is named parameters.